**What exactly under `/mnt/memory/` gets synced?**

*I assumed the whole `/mnt/memory/` tree mirrors to the cloud and hidden files in it are safe to clean out. True?*

Neither holds in a self-hosted Claude Managed Agents (beta) sandbox. Only the store directories, such as `/mnt/memory/user-preferences/`, are synced. The worker's file tools refuse to write to other paths under `/mnt/memory/`, and whatever a shell command writes there never reaches a store. As for hidden files, each store directory holds a marker named `.anthropic-memory-store` that ties it to its store, and it has to stay in place. If the marker is missing or altered while the directory still holds files, the worker doesn't sync that directory, and it leaves the directory behind when it finishes with the session.